**The Claude Desktop on 3P pilot**

A pilot of Claude Desktop on 3P, the desktop app on a third-party cloud provider, precedes the waves in a migration from Claude Enterprise. It should include a mix of roles and, where they apply, a CLI developer, a user of each restricted model, and a user from each identity group. The pilot tests the import, each connector, web search on each network users work from, the Primary Owner's history, and what users see when a request is flagged. It also covers resuming a CLI session, cost reporting by user, and how spend appears in the provider's billing console.